When a rule added in plain English needs a judgment that the ruleset does not yet have, the compiler in the Claude Cookbook's Python content moderation pipeline can define one. For a sentence about sign-up bonuses above $1000, it wrote a prose `judge` instruction, allowed true, false or null through `"type": ["boolean", "null"]`, and set `source_policy` to `"custom"`. Each rule reading that value was marked `"uses_llm_fields": true`. Such a model-judged value is called a derived field, and this one was named `signup_bonus_over_1000`.